The Anthropic Java SDK sets Java 8 as its minimum version and supports the later Java versions as well. Calls to the Claude API are written identically on every supported JDK (Java Development Kit). A statement such as `client.messages().create(params)`, which sends a message request through a client object, needs no change when the project moves from Java 8 to a newer JDK.